**Upward shadows and fresh objects in a generated deck**

Casting a shadow upward with a negative `offset` corrupts the PowerPoint file; the working method is `angle: 270` combined with a positive offset. Reuse is a separate hazard. Once an options or `shadow` object has gone through one `add*` call, its values have been converted to EMU in place, so the next call needs a newly built object. The same one-use rule covers the presentation itself, with one `new pptxgen()` per output file. Anthropic's `pptx` skill in the anthropics/skills repository lists all three among its gotchas for the `pptxgenjs` library.